**Worked example: sorting four accounts for EFS**

A software vendor on Claude Platform sells an assistant in which end users send open-ended prompts and get open-ended output, so the offering is promptable. Anthropic has approved the vendor to offer Enterprise Frontier Safeguards (EFS), in beta on select models, and has confirmed that it may do so for a promptable offering. By default the vendor holds the key and the bucket that stores safety data. Four accounts need a decision.

**Account A** accepts vendor custody. With a promptable offering and a vendor-held key and bucket, each customer has to be eligible. The vendor onboards A by getting approval for its user profile, the API record that separates A's requests from everyone else's.

**Account B** will hold its own key and bucket. B must also be eligible, and that would remain true even if the product were non-promptable. The order of work is fixed: onboarding runs as far as Anthropic's approval, and setup of B's bucket and key comes afterward.

**Account C** is not eligible. It receives no EFS through the vendor, and its requests go to a separate workspace where EFS is off. The separation matters because EFS covers every request in a workspace that has it on.

**Account D** is eligible and serves Claude onward to customers of its own. Those downstream customers cannot get EFS through the vendor, whatever D's own status.

| Account | EFS through the vendor | Action |
| --- | --- | --- |
| A | Once approved | Onboard |
| B | Once approved | Onboard, then set up its bucket and key |
| C | No | Use the EFS-off workspace |
| D's customers | No | Exclude from the EFS offer |